An operations lead at a logistics firm finds four separate write-ups of discussions about the same warehouse project, each kept by a different team and none referring to the others. He wonders whether anyone has built a product around that exact failure. It is the problem Circleback set out to solve, according to Anthropic's case study of the Claude-based meeting platform. Teams were creating disconnected meeting documents in isolation, which made it nearly impossible to connect related work or build on previous conversations. When AI models emerged, founders Kevin Jacyna and Ali Haghani saw an opportunity to transform those scattered conversations into structured, actionable organizational knowledge, and Circleback came out of that idea.